"It just held the thread" is how one user summed up moving a session from laptop to phone while waiting for a bag. The project was a dashboard to track clients during travel. The speaker was Armmand Hosseini of Customer Success at Ramp, quoted in Anthropic's July 7, 2026 announcement of the mobile and web release of Claude Cowork.